**Sending version and beta headers when listing federation rules**

A request for your organization's federation rules on the Claude API may carry a version string, an array of `AnthropicBeta` values, both or neither, because each is optional. The string, for example `2026-10-21`, goes in the header named `anthropic-version`. The array goes in the header named `anthropic-beta`. Both headers are accepted by List Federation Rules, the beta organization endpoint at `GET /v1/organizations/federation_rules`.